**So Wonda is basically there to replace Wondr Health's human coaches, right?**

No, the design keeps human coaches at the center. Every repetitive onboarding question taken on by Wonda, Wondr Health's Claude-powered AI coach, is meant to free a coach for the conversations that require a human. The coaches' expertise, empathy, and clinical judgment remain the core of Wondr's weight management program. The project team described the split this way: "The hybrid model was the design principle from day one: AI handles scale, humans handle depth." Wonda was built as a coaching layer that extends Wondr's coaches.